A developer about to join her first on-call rotation wonders what a late-night problem looks like when an agent shares the work. Sachin Malhotra of Anthropic's Continuous Integration team recounted one in his August 18, 2026 article on Claude Tag. At 10pm, a colleague messaged him on Slack that roughly 44 tests on a new service weren't firing. In the past, he wrote, that meant an hour-long investigate-and-fix process at his laptop. This time he pulled in @Claude and asked what it saw. Claude found that the tests had disappeared when a feature flag was turned on that morning, and that reverting it would be safe. Malhotra asked the colleague to revert the flag. Three minutes later, Claude pinged him on Slack, verifying that the skip rules had been removed and the error rate was back to baseline.